**Ending a subagent's wait at a usage limit**

A subagent that hits a usage limit during Claude Code's unattended retry mode can end up sleeping until that limit resets. For some usage limits, the wait can be ended instead. Anthropic added an environment variable for this purpose in version 2.1.336 of Claude Code, its agentic coding tool, under the name `CLAUDE_CODE_RETRY_WATCHDOG_MAX_SUBAGENT_MODEL_LIMIT_WAIT_MS`.